**I think of Opus models as coding tools. My project involves reading screenshots and carrying a task over many steps. Is Claude Opus 4.8 a reasonable fit?**

Your project overlaps with its stated strengths. Claude Opus 4.8 is particularly strong in four areas:

- long-horizon agentic work
- knowledge work
- vision
- memory tasks

Reading screenshots falls under vision, and carrying a job through many steps is long-horizon agentic work, so two of the four apply to you directly. For agentic use cases on Claude Opus 4.8, start the effort parameter, which trades intelligence against token spend, at `xhigh`. At that level, set a large max output token budget, beginning at 64k tokens and tuning from there.